**Does the Agent SDK keep a grand total across separate queries?**

*My script fires off several unrelated `query()` calls with the Claude Agent SDK. I expected the last call's `total_cost_usd` to include everything the script had spent, but it's much smaller.*

For independent calls, meaning calls with no `resume` or `continue` option, each call's results cover only that call. Nothing carries over, so your app does the accumulating. Take the last `total_cost_usd` from each call and add those values together. Don't add every result within one call: a call can yield several, and each holds the call's running total.

This applies to both the TypeScript and Python SDKs. Calls that resume the same session follow a different rule, because their results already include earlier spend. Your combined figure is still a client-side estimate and not authoritative billing data.